"The founder's playbook: Building an AI-native startup" closes its second chapter under the heading "Timing and orchestration are everything." There Anthropic says founders who effectively harness AI's research, automation and agentic coding capabilities can build a startup that operates with far more leverage than its headcount suggests. They can also dedicate the majority of their time and bandwidth to the work that actually matters. The playbook cautions that this doesn't happen on autopilot, since the founder orchestrating the AI tools needs to know how and when to apply them.